An engineer on a newsroom's fact-checking tool has the images, Secrets and values file ready on Kubernetes. She wants to start the server and see proof that it worked before moving on to the pods that run the agent's tools.

With self-hosted Claude Managed Agents, two commands from the extracted release archive's top directory cover both needs:

```bash
helm install cma-server kubernetes/server/chart --namespace cma-server -f cma-server-values.yaml --wait
kubectl -n cma-server logs job/cma-server-environment-default
```

The first installs the `cma-server` chart, using a values file that lists an environment with `name: default` and `namespace: cma`. The install creates the environment `default` and stores its key in the Secret `cma-environment`. That Secret is in `cma`, the sandboxes' namespace, rather than in `cma-server`.

The second command reads the job's log. She looks for one line that starts `filled Secret cma/cma-environment`.